A single trailing slash separates `https://example.com/mcp/` from `https://example.com/mcp`, and it's enough to give the two URLs different hashes. A changed scheme or path has the same effect, because the whole URL string goes into the digest. For an MCP App in Claude, this matters when computing the hash-based sandbox origin: the input has to be exactly the URL that the connector is configured with in Claude. Using any variant is a usual cause of failed `ui.domain` validation.